Before asking her parents to cover a subscription, a university student searches for what Claude Pro costs and finds an old blog post, a forum comment in another currency, and a friend's screenshot. None of them agree.

She can skip all three. Current pricing for the Claude Pro plan in her region is shown at claude.ai/upgrade, or in her mobile app store. Those are the places to check because monthly pricing varies by region and because price and plans are subject to change at Anthropic's discretion, which means an older post may be out of date. The US price is $20 per month. When she reads her local figure, she should remember that some regions include tax in the displayed price and others add it at checkout.